**Architecture decision record: running resumed turns on AWS**

*Status.* Accepted.

*Context.* Our agent produces long turns, and we want Resumable Messages, the Claude feature that lets a paused turn continue through resuming requests. The company hosts on AWS, and the current client calls Amazon Bedrock (bedrock-runtime) through Converse.

*Options on AWS.* All three offer the feature in beta.

- **Amazon Bedrock (bedrock-runtime).** Resumable Messages works through InvokeModel only, so our Converse client can't use it as written. AWS GovCloud is excluded.
- **Amazon Bedrock.** AWS GovCloud is excluded here too.
- **Claude Platform on AWS.** This is the third route.

*Decision.* Stay on bedrock-runtime and rewrite the calling layer for InvokeModel. We don't deploy in AWS GovCloud, so that exclusion doesn't block us.

*Consequences.*

1. **Beta status.** The beta header for the feature is `resumption-2026-10-08`. Anthropic provides the beta under the customer's agreement with it, for example the Commercial Terms of Service, together with the Beta Services section of the Service Specific Terms. The team lead reviews those terms before launch.
2. **Forecasting.** Model pricing lists per-model rates, but we reach Claude through a cloud platform, so the forecast draws its rates from cloud platform pricing.
3. **Spend control.** Any component in which an SDK resumes automatically must configure that SDK's limit on resuming requests. A reviewer rejects a change that relies on `max_tokens` for this purpose, since that value limits one request only. A component that resumes every pause in its own code must instead total `usage` and stop at a limit we set for the turn.